A deal team coordinator is assembling slides for Thursday's approval meeting and needs to know what files to expect once Claude finishes modeling the payoff on an acquisition.

The returns-analysis skill in Anthropic's anthropics/financial-services repository specifies two deliverables in its fifth and final step. The first is an Excel workbook with four parts: an assumptions tab, the returns calculation, sensitivity tables formatted with conditional coloring, and a scenario summary. The second is a one-page returns summary suitable for an investment committee (IC) deck.

The coordinator can plan one slot in the deck for the summary and pass the workbook to whoever checks the assumptions and arithmetic. That check matters under the repository's terms: its README says the agents draft analyst work product for review by a qualified professional, that every output is staged for human sign-off, and that users are responsible for verifying outputs.